If several update events fire in quick succession in Claude Code, your status line script does not run for each of them. The burst is grouped, and a single run follows when the changes have stopped. This behavior is a 300ms debounce on status line updates. Replacing the `command` value under `statusLine` in your settings is not subject to that wait, and the newly configured command is executed immediately.